**How an app decides whether to run a custom tool call in auto mode**

In auto mode for custom tools, a beta feature of Claude Managed Agents, the server judges each call while execution stays with the developer's app. Acting on the server's verdict is therefore the app's job. It should skip a call marked `deny`, request approval for one marked `ask`, and run one marked `allow`. The verdict is found in `evaluated_permission`, which the app needs to read on every `agent.custom_tool_use` event before running anything.